A scheduled task in the cloud may sit waiting for approval, or complete without sending its email or Teams message, when the Microsoft 365 connector tool it needs is on Always ask. The alternative removes the prompt: Claude may use the tool with nobody asked first, even in "Automatically approve" mode and in some scheduled tasks such as a Claude Code routine or a cloud scheduled task set to "Automatically approve." The permission that produces this unprompted use is called Always allow.